**Q: A profile deletion event says `deleted_credential_count` is 0. Can I conclude that no credentials were lost?**

Only after checking a second field. In the Compliance API's `ccr_agent_proxy_profile_deleted` activity, `deleted_credential_count` is the number of credentials deleted together with the Claude Code agent proxy profile, and it is best-effort.

Look at the boolean `deleted_credentials_unknown`. When it is true, the count could not be determined and is reported as 0, so the zero does not mean the profile had no credentials. The deletion may still have destroyed some, and in that case no per-credential `ccr_agent_proxy_credential_deleted` activities were emitted either. A report built on this feed should show "unknown" for such events and not add them up as zero.